**Decision guide: does the Dec 21, 2026 change to Claude's thinking summaries affect your app?**

A thinking summary is a summary of Claude's thinking, and streaming is the delivery of output in pieces as opposed to all at once. Anthropic's changelog reported on Dec 21, 2026 that thinking summaries no longer stream on two models, and it listed the change for API accounts. Two questions settle whether an application needs attention.

*Which model does the app call?* The change applies to Claude Opus 5.6 and Claude Sonnet 5.6. Anthropic said that earlier Claude models do not change, so an app built only on an earlier model can stop at this question. If the app calls both an earlier model and one of the two 5.6 models, only the calls to Claude Opus 5.6 or Claude Sonnet 5.6 are affected.

*Does the app stream thinking to show progress?* Some apps display thinking as it streams so that a user can tell that work is under way. On Claude Opus 5.6 and Claude Sonnet 5.6, thinking summaries no longer supply that gradual signal. For this case, Anthropic's entry offers a substitute: "If your app streams thinking to show progress, you can show a streamed token count (beta) instead." The streamed token count was labeled as a beta feature in that Dec 21, 2026 entry, and Anthropic presented it as an option that an app can use, with no requirement to adopt it.